Asking Claude to repair a syntax error in `primes.py` by editing the file itself is billed at the selected model's usual prices for input tokens and output tokens. A cost estimate also has to include some extra input tokens beyond the base count, and their number depends on the model. Those extra tokens come from the text editor tool, whose pricing structure is the one that other tools used with Claude follow.